**How long can an agent stay on an older model?**

Until that model is retired, and the move away from it is manual. Claude Managed Agents (beta) leaves each agent on the model that it was given, with no automatic switch to a successor. Past the cutoff, creating a session with an affected agent version returns a 400 error, turns in existing sessions fail, and scheduled deployments stop starting sessions. To find the cutoff for a given model, look up its retirement date on the Model deprecations page.